**So my MCP tool has been running as a background task for a while, and halfway through it needs to ask the user something. How do I get the question to them when I've already answered the original call?**

SEP-2663, the MCP Tasks Extension proposal created 2026-04-27, handles this through the client's polling. When your server reaches the point of needing input, such as an elicitation (a request for the user to supply information), it sets the task's status to `"input_required"`. The next time the client calls `tasks/get`, the server includes the request payload in the `inputRequests` field of the response. In the proposal's `hello_world` example, that payload is an `elicitation/create` request asking for the user's name, which the client later answers through `tasks/update`.